**Q: We want Claude's feedback on PRs but no approvals from it. Which Claude Approvals config?**

Use the starter policy "Keep two people on each change":

```yaml
# .claude/approvals.yml
version: 1
mode: observe
rules:
  - purpose: "A change takes two people."
    paths: ["**"]
    verdict: { claude: comments, seats: 2 }
    advisory: [claude/code_review]
  - purpose: "A change in a .claude folder takes two people."
    paths: ["**/.claude/**"]
    nested: inherit
    verdict: { claude: comments, seats: 2 }
```

It asks for two people on each change. Once you enforce it, a GitHub pull request usually needs one person besides the author, and Claude only comments. The first rule lists `claude/code_review` under `advisory`, so pull requests can get a Code Review, and that review is billed. Have two people with write access before you enforce the policy.